Samir teaches an evening course on building AI services. Each time he rehearses his demo notebook, it creates another practice agent and another container template, and he wants a final cell that tidies up what the run made.

For Managed Agents, the cleanup step is archiving. The demo involves two resources: the agent, which holds the model and system prompt, and the environment, which is the container template the agent runs in. Each has its own call in the beta namespace of the Anthropic Python SDK:

```python
client.beta.agents.archive(AGENT_ID)
client.beta.environments.archive(ENV_ID)
print("archived")
```

`AGENT_ID` is the `id` of the object returned by `client.beta.agents.create`, and `ENV_ID` is the `id` returned by `client.beta.environments.create`. Samir saves both values when the resources are created and places these lines last in the notebook, after his evaluations have finished.